**A key baked into the sandbox image**

While writing his own launch scripts for a genealogy-research agent, a developer copies the environment key into the sandbox image so that everything starts with one command. He reasons that customers have limited roles, so nothing can go far.

Roles in self-hosted Claude Managed Agents limit only the requests that a caller makes with their own token. Code that the agent runs is outside that limit, because it can call the server with any credential that its sandbox holds. An environment key can read events and post tool results in every session in its environment, so a script in one customer's session could read or write into another's.

The fix has two parts: run each session in a sandbox of its own, and keep the environment key out of that sandbox. The getting-started stack and the Kubernetes stack both do this already.